A newly hired analyst inherits a many-tabbed spreadsheet from a predecessor, and its balance sheet doesn't balance. Alice Fong of Anthropic's corporate finance and strategy team reported in May 2026 on how Claude for Excel handles this kind of problem. By her account, the tool had gone from being unable to follow references across tabs to tracing a balance sheet that won't balance through multiple tabs to find the root cause. She also has a habit for models she hasn't seen before: before investing time in one, she asks Claude to summarize the key drivers and flag structural issues. The analyst could begin with that same request, then ask Claude for Excel to trace the imbalance.